Packaging a Ruby allotment-garden waiting-list app into a container, a volunteer wants settings kept out of the code. He needs to know which variables the Claude client reads.

A Claude Platform on AWS client needs two values. `AWS_REGION` holds the AWS region, and `ANTHROPIC_AWS_WORKSPACE_ID` holds the ID of the Claude workspace that requests are routed to. With both set in the container, the Ruby client takes no arguments:

```ruby
client = Anthropic::AWSClient.new
```

Constructor arguments are the alternative:

```ruby
client = Anthropic::AWSClient.new(aws_region: "...", workspace_id: "...")
```

Both values are mandatory and neither has a default. Leaving either out makes the client throw during construction, before any request is sent. Install with `gem install anthropic aws-sdk-core`, and keep `AWS` in capitals, since `AwsClient` is a `NameError`.